A smart-speaker cooking timer answers spoken questions through the Claude API, and speed matters. In testing, variant B averages noticeably slower than A. The logs show that B's run met a burst of 429 errors, and the timer kept running while the client slept and tried again.

The eval's latency boundaries are wrong. When client-side retries and backoff sleeps (the pauses between attempts) count as model latency, whichever variant hit more transient errors looks slower, and the figure reflects the rig more than the model.

The model-latency column should time the final successful request only. The developer starts the clock immediately before each attempt and keeps the duration of the attempt that succeeded. Recording the attempt count per row keeps the retries visible in the data, and total wall-clock time can be stored separately if the team finds it useful.